**Opting a project out of Remote Control at startup**

A project can decline Remote Control at startup in Claude Code even if the organization's managed settings turn it on. Write `false` in the shared `.claude/settings.json` or in your own `.claude/settings.local.json`, and Claude Code follows it over the managed `true`. The reverse doesn't work, because Claude Code disregards a project or local `true`. Note that a server-managed `true` is its own case, described under enabling Remote Control for all sessions. The key involved is `remoteControlAtStartup`.